**Q: I've built a few apps with Adobe's React Spectrum component library. My impression is that the React Spectrum (S2) plugin in the Claude marketplace only reads documentation pages. Is that right?**

That covers only part of it. According to its listing on claude.com, the React Spectrum (S2) plugin provides tools for browsing the React Spectrum (S2) documentation, and that browsing includes three kinds of task. The first is listing and reading pages, which is the part you had in mind. The second is searching for the icons and illustrations that are available. The third is looking up available styling token values. A developer who needs an icon or a styling token value can therefore use the same plugin that reads the documentation pages.